Turning off earlier thinking is the fallback for teams that upgrade self-hosted Claude Managed Agents from 0.16.0 or earlier and can't adjust a proxy that filters their requests to the Claude API. The first choice is to update the filter, since the new release's model calls can otherwise fail. Two items go on the proxy's allowed list, one header and one field: `anthropic-beta` and `thinking.block_binding`.